**Q: Does the exam-forecast skill in the law-student plugin pick up on a professor's pet topics, and on the material that almost never gets tested?**

Both have their own place in the forecast template from Anthropic's claude-for-legal repository. A part headed "Professor hobby horses to watch" lists recurring topics, noting for example that one appeared in M of N past exams, along with trap patterns such as "hides jurisdictional issue in otherwise-clean facts". A separate part, "Topics covered this semester but rarely tested", lists material from the current course that past exams seldom reached. The template's instruction for that second list is "don't skip, but don't over-weight", so those topics still get studied.